Reading a file or directory, replacing a string, making a new file and adding text at a given line are the operations an application implements when it lets Claude work on files. Claude requests them by the command names `view`, `str_replace`, `create` and `insert`, in that order. Together these form the command set of the Anthropic-defined text editor tool on Claude Platform, and the handling code belongs to the developer.